**The Plugins and skills setting on claude.ai**

**Plugins and skills** is a setting on claude.ai that an organization can turn off to stop skill syncing to Claude Code for everyone. Syncing is the download of skills enabled on a claude.ai account. Once the setting is off, skills that were already downloaded stop loading and move to a `.trash/` folder. Their files can be recovered from that folder until Claude Code deletes them.